After a client contact in a law school clinic, obligations can fall on either side, so the log entry records both what the student must deliver to the client (with its deadline) and what the client is expected to provide (with expected timing). The entry also has a 2-4 sentence account of the substance, a follow-up date where one applies, and notes on details like the language used, the emotional tone or an observed family dynamic. The `--add` mode of `/client-comms-log`, in the legal-clinic plugin of Anthropic's anthropics/claude-for-legal repository, gathers these fields.